"Our engineers find Claude the best for programming—everyone prefers it relative to all other models we have tried." That assessment appears in an Anthropic customer case study, next to the statement "Everyone on our team is writing far more code using Claude than they are manually." Both remarks came from Nick Khami, an engineering manager at Mintlify, a company that runs a developer documentation platform.